**Comparison: The Two Halves of the Zoom Plugin's `TranscriptionManager` Class**

`TranscriptionManager` is the C++ wrapper class in "Live Transcription", a Windows Video SDK example for real-time speech-to-text in the partner-built Zoom plugin of Anthropic's knowledge-work-plugins GitHub repository. The example points to Zoom's `VSDK_TranscriptionAndTranslation`, in the videosdk-windows-rawdata-sample repository, as the official sample. The header includes `zoom_video_sdk_interface.h` and uses the `USING_ZOOM_VIDEO_SDK_NAMESPACE` macro, and the constructor takes an `IZoomVideoSDK*`.

Its methods fall into two groups.

| Called to control the feature | Called from delegate callbacks |
|---|---|
| `StartTranscription`, `StopTranscription`, `IsTranscribing` | `OnStatusChanged` |
| `SetSpokenLanguage`, `SetTranslationLanguage`, `GetAvailableLanguages` | `OnMessageReceived`, `OnOriginalLanguageReceived` |
| `SetMessageHandler` | `OnError` |

**Control methods.** Most of these work through an `IZoomVideoSDKLiveTranscriptionHelper*`. `StartTranscription` obtains it from `m_sdk->getLiveTranscriptionHelper()` and fails on null. It then checks `canStartLiveTranscription()`, calls `startLiveTranscription()`, and regards `ZoomVideoSDKErrors_Success` as success. `StopTranscription` calls `stopLiveTranscription()` on the same helper. `GetAvailableLanguages` builds its list from `getAvailableSpokenLanguages()`, which returns an `IVideoSDKVector<ILiveTranscriptionLanguage*>*` that the method loops over using `GetCount()` and `GetItem(i)`.

**Callback handlers.** These react to events that the SDK's delegate passes along, and they return nothing. `OnOriginalLanguageReceived` is for the message as it stood before translation. `OnError` has this signature and logs the names of the spoken and transcript languages:

```cpp
void OnError(ILiveTranscriptionLanguage* spoken,
             ILiveTranscriptionLanguage* transcript);
```